**Message with no stored copy: two Safety Cases API outcomes**

A flagged message with no stored copy can produce either of two results when you read it through the Safety Cases API on Claude Platform on AWS or Claude Models on Google Cloud (Anthropic managed). One result is a 404 error. The other is a response that contains no content. Client code on these platforms should be ready for both.